**Q: A big customer ran out of Claude credits in the middle of their workday, so their linked billing requests are being refused. Are they simply stuck until they top up, or can we keep them going?**

That decision is yours. When Anthropic refuses a customer-paid request under linked billing (beta), you have two options. You can pause the feature until the customer acts, which for a 402 error means checking limits and billing in the Claude Console. Or you can cover the usage yourself by resending the request as platform-paid, that is, without `billing_policy`, so that your own organization pays.

If you cover the usage, tell the customer for how long you'll do so.